`write:members`, the scope used for signing Claude Enterprise members out through the Claude Admin API (a beta endpoint), is tied to one organization: a key holding it functions only where it was created. Linked organizations therefore need one Enterprise Admin API key each, and each key is created by that organization's primary owner. The key should exist ahead of any incident that calls for a sign-out. Selecting `read:members` on it as well allows the same key to look up members by email address.